A federation rule in Anthropic's Workload Identity Federation, which decides which JWTs can be traded for Claude API tokens, may be enabled for one workspace, several, or all. The minted token still covers just one workspace. With a one-workspace rule, the token takes that workspace. With a broader rule, the client has to name one of the enabled workspaces or the token exchange will not succeed, and it does so through `workspace_id` in the exchange request.